**`screenshot` and `zoom` image size in the computer toolset**

`screenshot` and `zoom` images returned by a computer toolset driver (`computer_toolset_20260801`, beta) are never resized by the Anthropic TypeScript SDK. An image that goes over the model's image limits is rejected by the API, so the driver has to produce images that fit. For `zoom`, capture the requested region at display resolution instead of taking it from the scaled screenshot.